Suppose a team wants Google to run the service behind its Claude calls, as a piece of Google Cloud's Agent Platform, while its code uses either the Anthropic SDK or plain cURL. Of the two Claude offerings available on Google Cloud, the one matching that description is named Claude Models on Google Cloud (Google managed).